**Decision Guide: Does Crunchbase MCP Fit Your Role?**

Crunchbase MCP is listed in the Claude marketplace by Crunchbase. The questions below match common situations against what Crunchbase says the product does.

**Are you in one of the groups it was built for?** Crunchbase lists investors, go-to-market teams and product builders. It also includes anyone else who needs answers instead of only search results.

**Is your goal to evaluate companies quickly?** The company pitches Crunchbase MCP as a means of identifying high-growth companies, completing diligence in seconds and moving on opportunities before other firms catch on.

**Do you want market insight inside your own product?** A second use in Crunchbase's description is giving your customers foresight into market movements directly in your product, "without the engineering lift."

**Do you lack a technical background?** No code or technical training is required, since questions are asked in plain English. Crunchbase says it determines the filters, fields and connections you may not have thought to ask for, then replies with a complete, sourced answer.

**Are you comparing it with other MCP servers?** Crunchbase's claim is that most of them provide only raw search and list data. This comparison is the vendor's own.

**Do you need to know what tools it exposes?** There are 16, each prefixed `cb_`. Six belong to the `cb_expert` family: `cb_expert_resolve_entity`, `cb_expert_build_search`, `cb_expert_query_domain`, `cb_expert_query_answer`, `cb_expert_submit_search_feedback` and `cb_expert_submit_feedback`.